Synthetic evaluation datasets that closely approximate the daily tasks and processes of financial advisers are how one wealth management AI company tests models. Anthropic's models beat other models on these internal evaluations, a result that did not surprise the company's CPO, since its AI agents need strong logical reasoning and deep finance expertise and he considers Anthropic's models strong in both. The company is Nevis and the CPO is Philipp Burda. Nevis chose Opus 4.5 and Haiku 4.5, and Burda said Claude models run in its production agentic pipelines.